Seeing a refusal on more than one `session.status_idle` event in Claude Managed Agents does not always mean that several turns were declined. An earlier refusal can be repeated on idle events that come afterward, and this happens with async tools. Code that counts refusals or reacts to each one should allow for such repeats in sessions that use them. The script and thread rules for async tools govern the behavior.